**Q: Assigning a Go struct copies it, so `duplicate := original` on a Claude `MessageParam` gives me something safe to edit, right?**

Not in v2 of the Go SDK (API version `2026-10-21`). `MessageParam` is now a union whose fields, `OfUser`, `OfAssistant`, and `OfSystem`, are pointers. The copy points to the same message as the original:

```go
duplicate := original
duplicate.OfUser.Content = blocks // changes both duplicate and original
```

In v1, `Content` was a field on the struct itself, and setting `duplicate.Content` changed only the copy. A mechanical rewrite from `duplicate.Content` to `duplicate.OfUser.Content` therefore changes behavior, and it alters the history that you meant to keep. To get a separate message with different content, build a new one:

```go
edited := anthropic.MessageParam{OfUser: &anthropic.UserMessageParam{Content: blocks}}
```